A biologist who uses a shared research platform from the Broad Institute hears that a new version is coming and wants to know who is building it and what it adds. The Broad Institute explained this on Anthropic's Claude for Life Science Teams page. It said it has been working closely with Manifold on the next generation of the Terra.bio platform, called Terra Powered by Manifold. Among the upgrades it found most exciting are AI agents built on Claude. According to the Broad Institute, these agents "enable scientists to carry out tasks at an entirely new scale and efficiency and explore scientific domains in previously impossible ways." The institute described itself as creating and sharing tools to help empower scientists everywhere.